A project that depends on optional Model Context Protocol (MCP) capabilities such as sampling or elicitation finds them in any SDK that has to implement all non-experimental features, and those fully supported SDKs are the ones in Tier 1. An SDK under active maintenance that is still working toward full specification support belongs to Tier 2. One that is specialized, only partly implemented or experimental falls into Tier 3 of the MCP SDK tiers.